**As an admin, can I use a managed mod in Claude Code to cap a setting so it can't go above our organization's value, such as the cleanup period?**

You can from Claude Code 2.1.304. That release changed how a mod's `settings.read` hooks work: they now receive each settings layer and rewrite the merged settings, meaning the combined result of those layers. Because of this, a managed mod can turn an organization's setting into a ceiling.

The cleanup period is covered explicitly. The changelog names `cleanupPeriodDays`, the value that the retention sweep uses, as one of the settings that a managed mod can cap this way.